**Why a mod's `tool.call` hook may never see a call**

A Claude Code mod that logs or guards tools through the `tool.call` event can miss some calls altogether, even when its matcher fits them. This happens when a hook earlier in the order has already blocked the call, in which case no mod's `tool.call` hook runs for it. The hooks that always come ahead of mods in this way are the ones in managed settings.